**`client.Beta.UserProfiles.Providers.Google.DataControls` in the Anthropic Go SDK**

This beta service in anthropic-sdk-go has two methods for a user profile's Google data controls. `Get` reads them with GET /v1/user_profiles/{user_profile_id}/providers/google/data_controls. `Update` changes them with a POST to that same path. Each method takes a context, the user profile ID as a string and its own params struct, and each returns `*anthropic.BetaGoogleManagedDataControls` along with an error.

```go
var query anthropic.BetaUserProfileProviderGoogleDataControlGetParams
controls, err := client.Beta.UserProfiles.Providers.Google.DataControls.Get(ctx, userProfileID, query)

var params anthropic.BetaUserProfileProviderGoogleDataControlUpdateParams
controls, err = client.Beta.UserProfiles.Providers.Google.DataControls.Update(ctx, userProfileID, params)
```